**Can I tidy up the thinking text before sending it back?**

Q: The thinking I get from the Claude API is only a summary anyway, so I figured I could clean up those blocks or shorten the long `signature` string before storing them and replaying them with my tool results. Any harm in that?

A: Yes. The `signature` on each thinking block is a cryptographic signature, and it covers Claude's full, unsummarized reasoning, not the summary you see printed. When you replay the block in a follow-up request, the Claude API verifies that signature, and a block that fails verification gets the request rejected with a 400 error. Changing just the last four characters of the signature is enough to trigger the rejection, which the Python SDK raises as `anthropic.BadRequestError`. Store each thinking block as received and pass it back unchanged, signature included.